**Am I right that Rockhopper can tell human edits apart from AI edits when I compare versions?**

Yes. For reviewing changes before sign-off, Rockhopper MCP shows exactly what changed between versions of a file, down to the cell, and it indicates whether each edit was made by a person or by an AI agent. Rockhopper MCP is the integration in the Claude marketplace that connects files enrolled in a Rockhopper workspace to an AI assistant. A reviewer who is about to approve a spreadsheet can therefore ask the assistant which cells differ from the earlier version and see, edit by edit, whether a human or an agent was responsible.